**What can make a thinking titles request come back as a 400? I'm writing error handling and want the full picture, including account-level causes.**

One cause is tied to the organization. Thinking titles, the short status lines Claude streams while it thinks, are not eligible for HIPAA. When a HIPAA-enabled organization sends the `thinking-display-titles-2026-12-01` beta header, the request returns a 400 error. The header itself triggers the rejection, so the fix has two parts: omit the header, and set `thinking.display` to a value other than `"titles"`.

Handle two other cases as well. Setting `"titles"` without the beta header returns a 400 error. On Amazon Bedrock's `bedrock-runtime` endpoint, Claude 4.6 and earlier models might reject the header with a 400 error.